The nda-review skill in Anthropic's commercial-legal plugin (claude-for-legal repository) places a gate between a GREEN result and signature. Claude first reads `## Who's using this` in `~/.claude/plugins/config/claude-for-legal/commercial-legal/CLAUDE.md`. When the Role recorded there is Non-lawyer, Claude says: "This step has legal consequences (countersigning an NDA binds the company). Have you reviewed this with an attorney?" It does not go past this gate without an explicit yes from the user.